Deshawn, an engineering manager, is reviewing a proposal to plug a ready-made server for an outside service into his team's Claude application. The proposal calls it "a bundle of functions," and he wants to know whether that describes everything such a server can hold before he writes up the design.

The description is incomplete. The proposal concerns the Model Context Protocol (MCP), a communication layer that provides Claude with context and tools. In MCP, an MCP Server contains three kinds of things: tools, prompts, and resources. Tools are the functions Claude calls to accomplish tasks, each defined by a schema and a function. His team's server acts as the MCP Client and connects to the MCP Server that holds these. Deshawn's design write-up should therefore list tools, prompts, and resources as the contents of an MCP Server.